**Q: Pressmaster built a personalized model of each user from day one, right?**

No. The first version of Pressmaster, a startup that uses Claude to produce thought leadership content, relied on a static questionnaire that turned answers into copy. It was functional but flat, because generic prompts produced generic output. CEO and co-founder Raoul Plickat described the demand that followed: "More and more users were asking for tools to help them create first-person content." Pressmaster then pivoted to a dynamic system that builds a personalized model of how a user thinks about their domain. That model develops over time through interviews, voice recordings, uploaded materials and platform interactions, and it is used to generate content reflecting both what someone knows and how they would say it.